**Is there anything for Claude that can take my product list and give me labels I can print?**

Yes. Barcode Generator, a plugin listed on the Claude marketplace at claude.com/marketplace/plugins/barcode-generator, takes a list of products or other things and turns it into barcode labels ready to print, with names and prices on them. Its listing names three ways to print the result: on Avery sheets, on plain paper, or on a label printer. The list doesn't have to be shop merchandise, since the listing says "products or things". The marketplace page has an "Add to Claude" link for adding the plugin.